A technical editor named Tomás notices that one checker in his automated review seems unaware of the style notes he discussed with Claude earlier in the session. He assumed every worker would inherit the conversation.

In a Claude Code dynamic workflow, the JavaScript script that Claude writes creates each worker with this call:

```javascript
agent(prompt, options)
```

The call spawns one subagent with a clean context. That subagent sees only the prompt string it is given and nothing else, so Tomás's style notes have to be written into the prompt for the checker to know them. The options can set a label, a phase, a JSON `schema` for structured output, and a `model`. With a schema he can force each checker to return a structured verdict, and with the model option he can send a mechanical stage to a cheaper model.